**Seeing which helper is busy, waiting or finished**

A logistics engineer runs a Claude Managed Agents (beta) session in which child threads research different shipping routes. He wants one board showing what each thread is doing, and he expects to need a separate connection per thread.

The session event stream, `GET /v1/sessions/{session_id}/events/stream`, has four thread status events:

- `BetaManagedAgentsSessionThreadStatusRunningEvent`: the thread has begun executing.
- `BetaManagedAgentsSessionThreadStatusIdleEvent`: the thread has yielded and is awaiting input.
- `BetaManagedAgentsSessionThreadStatusTerminatedEvent`: the thread has terminated and will accept no further input.
- `BetaManagedAgentsSessionThreadStatusRescheduledEvent`: the thread hit a transient error and is retrying automatically.

Each one is emitted on the thread's own stream, and for child threads it is also cross-posted to the primary stream. Watching the primary stream is therefore enough to keep his board current, and a rescheduled thread can be labelled "retrying" instead of "failed".